A `null` where a program's standing would appear does not by itself show that a user profile has no status in that program. That is one possible cause. The others are that the caller's organization lacks the entitlement to read programs, or that this particular response leaves the program unreported. Every program is reported when the profile is retrieved. Programs are sets of Anthropic-approved capabilities or exemptions, and these rules govern the `BetaUserProfilePrograms` object in the Claude API's beta User Profiles API.